**The tool loop and Claude's thinking**

A tool loop is a series of Claude API requests in which Claude uses tools, and thinking can run inside it on supported models such as `claude-sonnet-5-5`. Thinking is the stable feature that lets Claude reason before it answers. In the loop, the application has thinking blocks to send back to the API. Two controls affect spending here. `max_tokens` caps thinking and text together and applies to each request separately, and a task budget tells Claude how many tokens the agent loop has, as a target and not a cap.